The Enterprise Frontier Safeguards (beta) application checks both the person applying and the company. The applicant supplies a government ID and a selfie, unless they have already verified their identity in Anthropic's Verification Portal. Legal holds the legal name and addresses, the registration country, number and date, and the majority owner with any record of ownership. Finance provides at least one publicly available figure with its source: revenue, valuation, funding raised or number of employees. Ask those teams early, since most answers sit outside your own.